Palette and type, layout and balance, motion, and an overall direction picked to suit a product and its industry are design questions that arise when making apps, websites, dashboards, presentations and forms for Tiniest Cloud. The Tiniest Cloud plugin in the Claude marketplace on claude.com addresses the look and feel of these projects in a dedicated component, separate from its connector, named tiny-design.